**Q: I've got a pull request planned for pyvar and I'm trying to get my bearings. I heard the results go through a Redis cache and that there's some sort of audit table for jobs. Have I got that right?**

Yes, going by the description of the `pyvar-arch-storage` skill, which ships in the Pyvar Arch Storage plugin in the Claude marketplace. Explaining how pyvar stores results, that description names a Redis result cache, which it calls "fail-open", along with SQLAlchemy async models and an audit table called VaRJob. The description as displayed on the listing trails off after those items, so they shouldn't be read as a complete inventory of the storage design. The skill is written as architecture notes for contributors to github.com/fibtecltd/pyvar.